**`inputNeededNotifEnabled` in Claude Code**

`inputNeededNotifEnabled` is a Boolean Claude Code setting for push notifications that reach the user's phone when a permission prompt or a question is waiting for input. It is unset by default and may appear in user, project, local, or managed settings files. One condition applies to local sessions: Claude Code sends these notifications only while the Remote Control feature is connected.

```json
{
  "inputNeededNotifEnabled": true
}
```